**I understood that the Claude Security plugin writes patches somewhere off to the side, so my working tree can't be touched during a fix job. Correct?**

Only the first half is right. When the Claude Security plugin for Claude Code turns vulnerability findings into patches, it drafts each one in a scratch copy of your repository. That isn't a guarantee, though, because an agent can still edit your own files by mistake. Check your checkout as soon as the patch job ends:

```bash
git status
```

The output shows whether any of your files changed while the agents worked. Make this check after every patch job, whether you started it from **Suggest patches** in the `/claude-security` menu or by asking in plain language.